Delete Code Artifact is the endpoint in Anthropic's Compliance API that permanently deletes a Code Artifact together with all of its versions. The operation is destructive and cannot be undone. Artifacts are pages, sites or documents from Claude products and Anthropic's built-in Artifact types. The request uses the DELETE method and identifies the Artifact in the path:

```
DELETE /v1/compliance/apps/code/artifacts/{artifact_id}
```